**Q: A rival just announced something big and my sales team is asking what it means for us. Am I right that the Marketing plugin's competitive-brief skill is meant for this kind of moment?**

Yes, that is one of its three stated uses. The competitive-brief skill in the Marketing plugin of Anthropic's knowledge-work-plugins repository says to use it "when a competitor makes a move and you need to assess the impact." The other two uses are building sales battlecards and finding positioning gaps and messaging angles that competitors haven't claimed. Because your sales team is the one asking, the battlecard use may apply as well: the skill researches the rival and generates a positioning and messaging comparison with content gaps, opportunities and threats.